Fetching every user of an Anthropic organization is what the Anthropic Terraform provider's user listing does when no limit is given, and a limit of 0 has the same effect. To cap the number of items fetched, a configuration gives a number to `max_items` in the `anthropic_organization_users` data source. The provider is public beta software.

```hcl
data "anthropic_organization_users" "everyone" {
  max_items = 0 # fetches all items, the same as leaving it unset
}
```